**Porting memo: bringing a macOS writing assistant to the web**

The macOS version of the assistant calls Claude straight from the device. It can do so because it is registered for App Attest, the Claude Platform authentication method for iOS and macOS apps. That method covers those apps only, so the web version needs a different design.

**What changes.** The web front end should call a back end that we run. The back end holds the credential and calls the Claude API. The reason is simple: anyone who uses a webpage can read a credential that sits in the page's code.

**The shortcut we are declining.** A page can send requests to the Claude API directly as cross-origin (CORS) requests, but the API accepts them only with the header `anthropic-dangerous-direct-browser-access: true`. Setting `dangerouslyAllowBrowser` to `true` in the TypeScript SDK makes the SDK send it. The shortcut has two costs:

- The key ends up in the page's code, exposed to every visitor.
- The header isn't always enough. Some organization and workspace settings, including legacy zero data retention (Legacy ZDR) and HIPAA readiness, block browser requests with or without it.

Under such a setting, the API answers a browser request with a 401 `authentication_error` whose message begins `CORS requests are not allowed for this Organization`. The credential in that request can be perfectly valid, and the Claude Console has no setting that overrides the block.

**Resulting layout.**

| Client | Path to Claude |
| --- | --- |
| macOS app | Direct from the device, with App Attest |
| Web front end | Through our back end, which holds the credential |